An Enterprise plan customer who wants priority access to Claude's specialized finance Skills should get in touch with their account manager. The general way in is a waitlist, open to Claude for Financial Services users, which Anthropic goes through from time to time to grant access to those who expressed interest. These rules apply because the feature, Claude for Financial Services Skills (six Skills for tasks such as valuation modeling, research reports, and due diligence), is still a research preview.